A teammate left a vague comment at the top of the Claude client module in an esports match-recap generator: "data handling terms apply here." The module wraps several calls, and only one lets the fast writing model get a plan from a smarter model. The developer cleaning up wants the comment attached to the right function and worded accurately.

That function uses the advisor tool, a beta feature in which an executor model consults an advisor model mid-generation. Its data handling terms apply to the `/v1/messages` endpoint when it is used with the `advisor` tool, meaning a Messages API request with type `advisor_20260301` in `tools`. The terms are eligibility for zero data retention (ZDR), with restrictions for Covered Models, and no HIPAA eligibility. Covered Models such as Claude Opus 5.6 require 30-day retention unless the organization qualifies for ZDR use. He moves the comment to that function and spells out both terms.